"Which ports, and which direction?" replies the network administrator at a commercial bakery group. An engineer has asked for firewall changes so that claude.ai can use a production-schedule MCP server. The group also has an IP allowlist on its Claude organization.

For an MCP tunnel in Claude Enterprise, the firewall has to allow DNS and outbound connections on TCP 443 to the required hostnames. Those two items go in the firewall request.

The allowlist is a separate matter, handled by a different person. An Owner adds the egress address of the deployment, which is the address that its outbound traffic comes from. If that traffic leaves through a forward proxy, the Owner adds the proxy's egress address instead. An organization with no IP allowlist skips this step.